Lost-and-found entries at a railway station are extracted from staff notes by Claude Sonnet 5, using a schema for the result. One field was written like this:

```json
"colour": { "type": "string", "nullable": true }
```

The downstream code saves whatever comes back without checking it.

Both habits need attention before the switch to Claude Opus 5.6. The keyword `nullable` is nonstandard, and nonstandard schema keywords must be removed from output schemas and from strict tools. The developer should search both places for it and for similar keywords.

Apps that use structured outputs or strict tools must also handle output that fails the schema, so the save step needs a path for a result that doesn't conform.

The two changes apply when migrating from Claude Opus 5.5, 5, 4.8, 4.7, 4.6, 4.5, 4.1, Claude Sonnet 5.5, or Claude Sonnet 5.